N-days are vulnerabilities that have been disclosed but remain unpatched. Anthropic studied them in "Measuring LLMs' impact on N-day exploits," an article dated June 8, 2026. The article evaluated how much large language models (LLMs) can accelerate and automate the development of exploits for N-day vulnerabilities.